# Code review: combining the browser and computer toolsets in TypeScript

This pull request builds an agent on the beta browser and computer toolsets of the Anthropic TypeScript SDK. `MyBrowser` and `MyDesktop` are the team's own drivers, the classes that operate the browser and the desktop. The inputs `backend`, `display`, `urlPolicy`, `confirm` and `client` are created elsewhere in the project. Here is the approved version:

```typescript
const browser = new MyBrowser(backend, { urlPolicy });
const desktop = new MyDesktop(display, { confirm });
try {
  const runner = client.beta.messages.toolRunner({
    model: "claude-opus-5-6",
    max_tokens: 1024,
    tools: [browser, desktop],
    messages: [
      { role: "user", content: "Copy the heading on example.com into the open text editor." }
    ],
    stream: true,
    runToolsEagerly: true
  });
  for await (const stream of runner) {
    console.log(await stream.finalMessage());
  }
} finally {
  await Promise.all([browser.close(), desktop.close()]);
}
```

**Routing.** No custom dispatcher is needed. With both instances in `tools`, the tool runner (the SDK helper that drives the loop) looks at each call's `toolset_name`, `browser` or `computer`, and picks the right instance.

**Options on the desktop.** An earlier draft passed `urlPolicy` to `MyDesktop` too. The computer class accepts just `configs`, `confirm` and `toolConfigs`. Only the browser class also takes `urlPolicy`, `filePolicy` and `browserState`.

**Swapping `confirm` mid-run.** The author proposed replacing the approval callable once the task was under way. Constructor options are fixed once the instance exists, so the final callable has to be passed at construction.

**Concurrency.** `runToolsEagerly: true` lets a call start before the response ends. It does not make calls on a single toolset overlap: they execute one at a time, and no setting disables that.

**Cleanup.** The `finally` block closes both instances even when the loop throws.